**New token is on disk. What makes the running agent start using it?**

*I replace the sandbox's credentials file after each Linked billing refresh, and I'd like to know what triggers a reload.*

Two events do, in the Claude Platform OAuth beta. One depends on the clock: the Anthropic SDK reads the credentials file again during the last 2 minutes before `expires_at`, a window that shrinks to the last 30 seconds in Java. The other is a rejection: once a request with the customer's earlier access token gets a `401`, the client can read the file again and send the request with the new token.

TypeScript and C# differ on the second path. With either SDK on its own, the request that got the `401` fails. Send it once more and the next request carries the new token.